**Our feature flags generate per-action settings for Claude's browser tool. One flag combination switched everything off and the request errored. Expected?**

Yes. On the Claude API's `browser_toolset_20260801` entry, `configs` adjusts individual member tools, and a `configs` that leaves no member enabled returns `invalid_request_error`. Have your generator enforce all four rules:

1. Every key is a member name.
2. Each member's value contains only `enabled` and `defer_loading`.
3. All enabled members share the same `defer_loading` value.
4. At least one member remains enabled.

This entry disables one member and satisfies them all:

```json
{
  "type": "browser_toolset_20260801",
  "configs": {
    "zoom": { "enabled": false }
  }
}
```

When the flags disable browsing entirely, drop the toolset entry from `tools` instead.